**Message patterns in the Model Context Protocol (revision 2026-07-28)**

Message patterns, as the 2026-07-28 revision of the Model Context Protocol (MCP) specification defines them, are the ways a client and a server compose JSON-RPC requests, responses, and notifications into interactions. The core protocol has three of them: Request and Response, Multi Round-Trip Requests, and Subscribe and Notify. Each one is a particular arrangement of those same three JSON-RPC message kinds.